`session.status_idle` ends a turn in the Claude Managed Agents (beta) reference custom tool loop for TypeScript only if `stop_reason.type` is not `requires_action`. The loop then sets its `done` flag and clears its map of pending calls. The events `session.status_running`, `user.message` and `user.define_outcome` set `done` back to false, while `session.status_terminated` and `session.deleted` also empty the pending calls.

```typescript
switch (event.type) {
  case "session.status_idle":
    done = event.stop_reason.type !== "requires_action";
    if (done) calls.clear();
    break;
  case "session.status_running":
  case "user.message":
  case "user.define_outcome":
    done = false;
    break;
  case "session.status_terminated":
  case "session.deleted":
    calls.clear();
    break;
}
```